"What's the living room temperature?" is the typical opening line for a smart thermostat's companion app. One tool call returns one number, and most conversations end there. After the team let Claude call tools from scripts, these short chats got no cheaper.

The team had enabled programmatic tool calling, a Claude API feature that runs Claude's tool-calling code in a code execution container (`code_execution_20260120` or later). It involves a trade: a small fixed overhead for container startup and script generation, in exchange for large savings on tool-result tokens and model round trips. A single reading offers almost nothing to save. With few calls and small responses, especially on the first turn of a conversation, the overhead can exceed the savings.

The developer can keep the temperature tool direct-only by omitting `allowed_callers` or setting it to `["direct"]`. Other tools in the same request can still be called programmatically.